**`tunnel-setup` vs. `mcp-tunnel`: I figured both Secrets were disposable setup leftovers on our Helm MCP tunnel. True?**

Only one of them is. On a Claude Enterprise MCP tunnel, `tunnel-setup` contains the setup token, and you delete it once setup passes. The `mcp-tunnel` Secret has to stay, on Helm and on Argo CD, because it can hold a certificate authority (CA) that is already on the tunnel, and setup keeps that CA when it runs again.

Docker Compose has an equivalent: leave the `data/` directory in place, since it can hold such a CA too. If your install goes by another name, read that name in place of `mcp-tunnel`. These repair rules cover research preview tunnels only on release 3.0.0 or later.